**How are auto receptionist policies handled in the Zoom Phone API? I see two similar-looking paths.**

The two paths work at different levels. The shorter one, ending in `/policies`, covers the auto receptionist's policy itself: GET reads it (`getAutoReceptionistsPolicy`) and PATCH updates it (`updateAutoReceptionistPolicy`). The longer one ends in `{policyType}` and covers what the API calls policy subsettings: POST adds one (`AddPolicy`), PATCH updates one (`updatePolicy`) and DELETE removes one (`DeletePolicy`). All five appear under the Auto Receptionists tag in the Phone reference of the Zoom plugin for Claude.

```
GET    /phone/auto_receptionists/{autoReceptionistId}/policies
PATCH  /phone/auto_receptionists/{autoReceptionistId}/policies
POST   /phone/auto_receptionists/{autoReceptionistId}/policies/{policyType}
PATCH  /phone/auto_receptionists/{autoReceptionistId}/policies/{policyType}
DELETE /phone/auto_receptionists/{autoReceptionistId}/policies/{policyType}
```